`continue-scan.md` is a job recipe in the claude-security skill of the Claude Security plugin for Claude Code, published in the anthropics/claude-plugins-official repository. It covers resuming a security scan that stopped, and the user invokes it by typing:

```
/claude-security continue the scan
```

The recipe tells Claude to ask no question and to make no new report directory, and a report is written only at the points where the recipe calls for one. If the resumed call fails or is stopped in its turn, that is treated as a new stop.